A librarian wants Claude to write short catalog blurbs. She pasted a book description and a blurb she liked at the bottom of her prompt, with nothing to mark where one ends and the other begins, or why either is there.

What she pasted is an example for one-shot prompting, the technique of guiding Claude with a sample input/output pair. A well-formed example has three key elements. The first is a clear introduction, such as "Here is a example input with an ideal response". The second is XML tags for structure, such as `<sample_input>` and `<ideal_output>`. The third is a concrete example that demonstrates the desired behavior. Her revision has all three:

```
Here is a example input with an ideal response
<sample_input>
A 300-page illustrated guide to growing vegetables on balconies.
</sample_input>
<ideal_output>
Small space, big harvest: an illustrated guide to balcony vegetables.
</ideal_output>
```